**Field guide: four places a value can live in an Anthropic Go SDK response**

Data that the Claude API returns ends up in one of four spots once the Anthropic Go SDK has decoded it. The `Animal`, `Dog` and `Cat` names below are illustrative.

*In a declared field.* These are plain Go values. Decoding `{"owners": 1, "name": null}` into an `Animal` leaves `res.Owners` at 1, `res.Name` at `""` and the unmentioned `res.Age` at 0. Because null and missing both collapse to the zero value, `res.JSON.Age.Valid()` is the test for whether a value was supplied.

*In the overflow map.* A property that the struct does not define, for instance one from an API feature newer than the SDK, is kept under its JSON key. Fetch its raw JSON with `res.JSON.ExtraFields["my_unexpected_field"].Raw()`.

*On a union's flat surface.* A union is a value with several possible shapes, called variants. For responses, the SDK merges every field of every object variant into one struct: `Owner` from both animals, `DogBreed` from `Dog`, `CatBreed` from `Cat`. Reading `animal.Owner.Address.ZipCode` needs no conversion. If a variant is a primitive, it appears among those properties with an `Of` prefix and the tag `json:"...,inline"`.

*Inside a concrete variant.* When the logic depends on the shape, convert the union with its `.AsFooVariant()` method, or with `.AsAny()` where the union offers it:

```go
switch variant := animal.AsAny().(type) {
case Dog:
	fmt.Printf("dog: %+v\n", variant)
case Cat:
	fmt.Printf("cat: %+v\n", variant)
default:
	panic("unexpected type")
}
```

The `default` branch catches any type that the cases do not name.